Bringing Workday's agents, data and actions into Claude is the job of a plugin offered in the Claude marketplace. Its listing opens with the instruction "Connect Claude to Sana" and carries an "Add to Claude" link. The plugin is named Sana from Workday, and its marketplace page is found at claude.com/marketplace/plugins/workday.